**Eight expectations for a Claude Code plugin command**

Eight practices describe what a slash command bundled in a Claude Code plugin should do. It should route every plugin-internal path through the `${CLAUDE_PLUGIN_ROOT}` variable, check its inputs early, document the plugin's structure and work with the plugin's components. It should also give helpful error messages, cope with edge cases, stay focused and be tested across installations. These eight form the Best Practices Summary of the command-development reference in the plugin-dev plugin, in the anthropics/claude-plugins-official repository.